# How a scheduled Managed Agents deployment keeps time

The Sentry triage quickstart (`managed-agents/sentry` in `anthropics/claude-quickstarts`) runs on a *deployment*, a Claude Managed Agents resource that bundles an agent, environment, vault and first user message with a cron schedule. Its `skill.md` describes how that schedule behaves.

Cron expressions are read as wall-clock time. The expression `0 9 * * 1-5` in `America/New_York` fires at 9:00 AM Eastern whether or not daylight saving time (DST) is in effect. The two changeover days are the edge cases: a local time that does not exist on spring-forward day is skipped, and a time that occurs twice on fall-back day fires twice. Where that matters, the advice is to schedule outside 1-3 AM local or to use UTC.

Three limits apply. Granularity is per-minute, a run may start up to 10 seconds late, and an organization can have up to 1,000 deployments. To confirm that an expression fires when intended, read `schedule.upcoming_runs_at` in the response to `deployments.create`; the quickstart's `deploy.py` prints it.

A trigger does not always produce a session. Every trigger writes a deployment run record, and the record carries `error.type` when no session resulted. What happens next depends on the kind of failure. Permanent ones, `vault_not_found_error`, `agent_archived_error` and `environment_archived_error`, pause the deployment automatically and set `paused_reason`, so a misconfigured deployment does not go on failing indefinitely. Transient ones, such as rate limits and backend errors, leave the schedule active. The quickstart's `runs.py` lists both kinds.

If the scheduled time has passed and no run record exists, the likely causes are a paused deployment (check `paused_reason`) or looking before the up-to-10-second jitter has elapsed.